**Dropping seats that a Claude Team plan no longer needs**

Cutting seats from a Claude Team plan yields no prorated refund on submission; the lower count starts at the next renewal, which on an annual plan is the annual renewal date. An Owner or Primary Owner first frees the seats, if needed, by removing or reassigning members. In Organization settings > Organization and access, "Manage" under Total seats leads to "Add or change seats," where the "-" beside a seat type reduces it. "Next," the confirmation box and "Confirm & purchase" complete the seat allocation reduction.